Changes to **Default model** and **Always start with the default model** on a self-managed seat tier (one that a Claude for government organization created) reach users when Claude Desktop next refreshes its configuration. A new default, the model that new chats, tasks, and Code sessions start on, appears the next time users start Claude Desktop. Setting or changing **Default model** prompts users on the tier who have the app open to restart. To avoid the prompt, set it before the tier's users first open Claude Desktop.